A catering company runs two assistants. The menu planner is built on the Claude Agent SDK, while the event-quote chat stores turns in its own table and assembles each request by hand. Which one needs work before moving from Claude Fable 5 to Claude Fable 5.2?

Only the quote chat does. Claude Fable 5.2 runs a prefix check, which returns a 400 error when a `thinking` block comes back after the `system` prompt, `tools` or earlier messages changed. Where Claude Code, claude.ai, Claude Managed Agents or the Claude Agent SDK manages the history, nothing changes.

Code that builds the `messages` array itself has three jobs. It keeps the history append-only, it freezes `system` and `tools` for the whole session, and it tests for prefix check failures against `claude-fable-5-2` before production traffic switches over.